Thirty pages, 25 embedded charts, 12 comprehensive tables and 10,000 words are the floors below which a DOCX initiation report counts as "INCOMPLETE" and must not be delivered. Delivery is also blocked when the XLS financial model is absent, labelled "MISSING DELIVERABLE", and when charts appear as text descriptions rather than real PNG/JPG image files, labelled "MAJOR FAILURE". These stop conditions come from the Quality Control Checklist for Initiation Reports, used by the initiating-coverage skill in Anthropic's anthropics/financial-services repository.